**Q: My plan: attach our encryption key on Monday, sort out the Compliance API and paperwork later in the week. Any problem?**

Monday's step may fail. Anthropic can refuse to attach a customer-managed encryption key (CMEK) unless two things are already in place. The Compliance API has to be turned on, and Anthropic has to have approved your organization for Access Transparency, the feature that records human access to your data by Anthropic personnel. Having just one of the two still leaves the attachment open to refusal.

Reverse the plan. Turn on the Compliance API, confirm the approval, and attach the key last. Enterprise Frontier Safeguards and Enterprise Data Controls include the approval. Without either, ask your Anthropic account representative for it.